**Claude Academy tutorial: "Delegating and scheduling tasks in Claude Cowork"**

"Delegating and scheduling tasks in Claude Cowork" is a Claude Academy tutorial in the form of a 4-minute video. It covers two things. First, it shows how to prepare for a major call with Claude Cowork by pulling context from a calendar, Slack, email and past meeting notes. Second, it demonstrates how to set up recurring tasks that run automatically on the user's preferred schedule.